A toy maker's cleanup script cleared the "brand" label from forty Claude projects, surprising staff who had never been able to blank that field themselves.

The field is a project tag key that the organization requires on newly created projects. In claude.ai, people can change a required key's value but not remove it. An Admin API key with the project tag scopes isn't held to that limit and can remove the value. The Claude Admin API (project tags are in beta, header `ce-project-tags-2026-10-09`) also doesn't say which tag keys are required, so the script can't look this up. The developer has to ask an organization owner and keep those keys out of removals.

Owners manage the setting on the tags page, https://claude.ai/admin-settings/tags. They make a tag key required on newly created projects there, and also allow a tag key on chats and sessions or require it on new ones.